Twice this month an administrator at a rail maintenance contractor edited the track-inspection plugin in claude.ai. The first edit reached crews by itself and the second never did, although the plugin was fixed to a version both times.

On a pinned Claude Enterprise plugin (`served_version_pinned: true`), two conditions decide this. A version saved in claude.ai might be served without anyone choosing it only when the pin was last set in claude.ai and the newest version before the save was the served version or a waiting one (stored pending its content scan). The flag stays `true`.

Otherwise the save is stored until someone chooses it: when the pin was last set through the Plugins API, or when the newest version was another one, such as an unserved upload. API pins set before November 8, 2026, count as set in claude.ai. To serve the second edit, set `served_version_id` with `POST /v1/organizations/plugins/{plugin_id}`.